A customer who stops answering open questions has not turned the job down, so silence must never be treated as a no. In that situation Claude may quote with exclusions that name the unanswered questions, or hold off quoting, but the inquiry is not blocked. An inquiry replaced by a later revision is different: it is blocked, and the newer revision gets quoted. Anthropic's Claude for Manufacturing plugin marks these cases as `stale` and `superseded` in the `inquiry_state` field, which its quote-build skill keeps apart from the bid decision.